The ticket-deflector skill in Anthropic's Small Business plugin has a refund-request example in which Claude gathers context before drafting anything. A PayPal lookup returns the transaction that matches the customer's email address, showing its transaction ID, amount, date, status and whether a refund has already been issued. A HubSpot lookup then returns the contact's lifecycle stage, number of prior orders and notes. In the made-up sample data, the stage is Customer and there are 2 prior orders.